Three weeks into building a route-planning assistant for a dairy cooperative, a developer wonders what stops a teammate from pointing the agent at some arbitrary tool service on the internet. She has started sketching a review script that rejects unknown URLs.

Self-hosted Claude Managed Agents already has that gate. Model Context Protocol (MCP) servers give agents tools for working in other systems, and the self-hosted server connects only to MCP hosts on its allowlist, the `mcp.allowed_hostnames` setting. A new server starts with that list empty, so it reaches no MCP host until someone adds one in the settings file and applies the change:

```yaml
mcp:
  allowed_hostnames:
    - mcp.example.com
```

With this entry in place, the cooperative's server can connect to `mcp.example.com`. Any host missing from the list stays unreachable over MCP.